A public library's catalogue assistant on the Claude API gets bursts of questions after school and long silences in between. Its developer has two ideas: one aimed at that pattern of busy and idle hours, and one that caps how long a search may run. Timing a sample question shows neither effect.

Each idea has its own cheapest route. A latency change that acts on the shape of traffic is measured from the logs, where the real pattern of requests is recorded. A limit is measured by a count on recorded runs, so the developer goes through past searches and counts against the proposed cap. That count matters because a stop that fires costs an answer. Neither change is called a win until the project's quality eval shows that answers held and a measurement shows that the wait fell.